A user might tell Claude "I need a landing page", "a page for my event", "build a site for my business" or simply "make me a website". Requests of this kind are what the WeInc plugin assigns to its make-website component. According to WeInc's own listing in the Claude marketplace, the result is a live-ready WeInc site, produced in seconds.